# Two readings of the same symptom

The `incident-investigate` skill in Anthropic's claude-tag-oncall plugin keeps a checklist of cases where the obvious reading of a signal may be wrong. This table sets the obvious reading beside the alternative and the check to run.

| Symptom | Obvious reading | Alternative | Check |
|---|---|---|---|
| Throughput or success metric at zero | The service stopped | The agent or exporter stopped reporting | An independently collected signal: load balancer request count, downstream intake, host-level CPU |
| Dashboard for "the service" looks fine or broken | The whole fleet shares that state | The default avg or sum hides per-shard differences | Switch to max, or group by host, pod or shard |
| A consumer reads one series of a per-instance metric | It reflects the live service | It shows a dead instance's last minutes | Aggregate across series in the query; never index into the list |
| Anomaly monitor reports below the band | Traffic is near zero | A burst in the lookback inflated the band | The same hour on previous same-weekdays |
| Permission error for a caller that is plainly granted access | The grant is broken | The receiver saw the last hop's identity | The receiver's own log |

For the zero metric, a second signal that is flat and normal points at the metrics pipeline rather than the service. Anomaly monitors also mislead on recovery: a long dip drags the band down, so "recovered" may mean only that the detector adapted. For the permission error, the receiver sees the principal of a proxy or forwarding service account rather than the originator, and the log should be read for the principal that actually arrived before any grant is touched.